`BitmapData::Stride` is read in the YUV-to-RGB sample of the Zoom plugin's UI Integration Guide for Zoom Video SDK Windows because the stride of a locked bitmap may include padding. Each pixel address in the 24bpp Bitmap is `rgbPtr + y * stride + x * 3`. The three bytes go in BGR order, which is the bitmap's format, and each is clamped to 0–255.

```cpp
int stride = data->Stride;  // May include padding!

unsigned char* pixel = rgbPtr + y * stride + x * 3;
pixel[0] = (B < 0) ? 0 : (B > 255) ? 255 : B;
pixel[1] = (G < 0) ? 0 : (G > 255) ? 255 : G;
pixel[2] = (R < 0) ? 0 : (R > 255) ? 255 : R;
```